The pro desktop collaboration client is the first of five macOS Video SDK scenarios in the Zoom plugin, a partner-built Claude plugin in the anthropics/knowledge-work-plugins repository. Two features define it. One is a multi-pane participant layout with advanced controls. The other is a desktop-focused user experience (UX) intended for share-heavy sessions.